"Iterative Collection", Pattern 4 in the interactive-commands reference of the plugin-dev plugin's command-development skill, gathers several items in a Claude Code slash command. An opening AskUserQuestion call establishes how many items there are. The example counts team members:

```markdown
Question: "How many team members should we set up?"
Header: "Team size"
Options:
  - 2 people
  - 3 people
  - 4 people
  - 6 people
```

The command then calls AskUserQuestion once per member from 1 to N to get a role, stores each answer, and finally creates one team configuration file with all members and their roles.